The prefix check on Claude Sonnet 5.6, which verifies that nothing before a returned thinking block has changed, also covers thinking blocks from Claude Sonnet 5.5 and Claude Haiku 5.5. When migrating Messages API code from either model, make system prompt or tool changes in new conversations. A running conversation that needs an edit, or already has one, has two options: finish it on the current model, or drop the failing blocks.